To see what each agent in a background dynamic workflow has found, a Claude Code user opens the run's progress view, which lists every phase alongside its agent count, and drills into a phase. The command that opens this view is `/workflows`:

```text
/workflows
```

Sometimes it presents a list of runs first, in which case selecting the wanted run and pressing Enter opens it. The workflow feature comes with paid plans (Pro turns it on in `/config`), the Anthropic API, Amazon Bedrock, Google Cloud's Agent Platform and Microsoft Foundry.